**How do I remove a single memory without deleting the whole store? Ideally I'd state which content I think I'm deleting.**

Use DeleteMemory, which in Claude Managed Agents (beta) targets one memory by its `mem_...` ID:

```http
DELETE /v1/memory_stores/{memory_store_id}/memories/{memory_id}
anthropic-beta: agent-memory-2026-07-22
```

A memory is one text document inside a memory store, so this is narrower than `DELETE /v1/memory_stores/{memory_store_id}`, which deletes the store. For your second point, DeleteMemory accepts an optional `expected_content_sha256` parameter, where you supply the SHA-256 hash of the content you expect. Leave it out for a plain delete. The `precondition` object isn't the tool here, since only UpdateMemory accepts it. Deletes also keep working on an archived store.